The missing-`tool_result` error of the Claude API concerns client tools, the ones your code executes:

```text
`tool_use` ids were found without `tool_result` blocks immediately after: toolu_01PjgRJLbXrXEMZwDNYLnBqk. Each `tool_use` block must have a corresponding `tool_result` block in the next message.
```

In a turn that mixes server and client tool calls, three faults in the follow-up user message trigger it: content placed ahead of the results, results for only some of the `tool_use` IDs, or no `tool_result` blocks at all. These fail earlier than the error about an unresolved server tool call.